A spreadsheet-cleanup agent built on Claude makes about 12 requests per file, and its maintainer wants it to cost less. One idea for the next eval round is a 400-token block in the system prompt that tells the agent to skip redundant checks.

When cost is the hill-climbing goal and the candidate change is prompt text, price the instruction before running anything. Multiply its input tokens per request by the requests per case, then weigh that against the predicted saving. Here the block adds 400 × 12 = 4,800 input tokens to every case. The maintainer converts that to money at the provider's per-token prices and compares it with the expected reduction. If the saving is smaller than the addition, the idea is disqualified on paper, and the round is kept for a candidate that can pay for itself.